**Q: Cacheable prefix: what order, and what does a breakpoint do?**

According to the `commerce-prompt-caching` skill in the anthropics/commerce-agents repository, a request's cacheable prefix runs `tools` first, then `system`, then the messages. A cache breakpoint is a mark that ends a span of that prefix, and the next call reads the span back from cache.

The repository's reference agents follow this order with one breakpoint per part. The last tool closes the tool span, the static system text closes the system span, and the newest persisted message closes the conversation span.